Rafael, a tooling engineer, writes a chain of branches in Anthropic's Python SDK, one for each kind of value. He wants maintainers to be alerted when a new kind is added, without crashing the programs of people running an older release.

The `CLAUDE.md` guide in anthropics/anthropic-sdk-python calls this exhaustive dispatch and says to end the chain this way:

```python
if TYPE_CHECKING:
    assert_never(x)
```

With that ending, a new variant is a type error for the SDK's maintainers and does nothing at runtime. The guide forbids calling `assert_never` outside `TYPE_CHECKING`, because a value that this SDK version doesn't know yet would then raise in the user's code. For a branch that checks several types at once, Rafael uses a tuple with `isinstance`, as the guide also directs.